**Scope boundary of `write:plugins` with linked organizations**

`write:plugins`, the Plugins API scope accepted by `POST` and `DELETE` endpoints, acts only on the organization in which its Enterprise Admin API key was created. For a Claude Enterprise customer with several linked organizations, changing a plugin's installation settings therefore takes a key made in the organization holding that plugin. A group rollout can use that one key with `read:rbac_groups` added for looking up the group. Alternatively, the write steps can use a second key created in the plugin's organization.